To bypass PgBouncer in transaction mode ahead of the 0.20.0 upgrade of self-hosted Claude Managed Agents, the servers can talk to the database without the pooler. A later rollback should keep that direct route, which is why the edit belongs in both releases' files. Only the release running now should have the edit applied at this stage. The value to change is the servers' connection string, named `database.url` on Kubernetes, and it should point at the database itself.